A restaurant group's owner calls her accounting firm and says costs feel high this quarter. She wants to know which teams and which merchants took the money. Her group also pays some suppliers in a second currency, and her advisor, Mei, does not want those amounts added into one misleading sum.

With the NumbersGame Ramp plugin, which lets accounting firms read a client's Ramp business in Claude, Mei can ask, "Where did the money go?" The plugin gives exact spend totals by department, merchant, person, GL (general ledger) account or month. It never mixes currencies, so spending in one currency is not folded into a total in another. Mei could ask for totals by month to see the trend, then by merchant to see who was paid.